**Seeing what fills your Claude Code context window**

Typical token figures say little about a specific Claude Code session, since usage changes with the files read, the MCP servers connected and the size of CLAUDE.md. To get real numbers split into categories, receive suggestions for optimizing them, and confirm which auto memory and CLAUDE.md files made it into the session, use the one command that gives all three, at whatever moment you need it:

```
/context
```